A TLS-terminating proxy is how the console of a self-hosted Claude Managed Agents server, its webpage for agents and sessions, gets served over HTTPS. The proxy sits in front of port 8400. Without HTTPS, sign-in is restricted: over plain HTTP, it works at `localhost` or `127.0.0.1` and at no other address.